**Do Claude Code's security tools replace our scanners? And what if we can't use Anthropic's managed products at all?**

They don't replace anything. According to "The path to an AI-native SDLC: where and how to start" (December 17, 2026), Claude Code's security tools run in addition to your current scanners. If your organization can't use Anthropic's managed products, the article says the practices still apply: you can run `/security-review` and the open-source security review GitHub Action yourself. This guidance appears under the security lead role, an owner the article says most organizations need from the start of the rollout.